Someone keeps posting abusive replies in the Model Context Protocol (MCP) project's Discord, and a community member who has been asking them to stop wants to know who can actually act. Community Moderators can. They hold moderation rights and tools on Discord and GitHub Discussions, have access to private moderator channels, and may warn, mute or temporarily ban users for Code of Conduct violations. Moderators are listed in `MAINTAINERS.md` in the `modelcontextprotocol/modelcontextprotocol` repository.

The community member also asks whether moderators answer to anyone. Core Maintainers, MCP's project-wide technical leadership, may remove a moderator who fails to uphold moderation standards or who violates the Code of Conduct. A moderator is also free to step down at any time.